Priya's company has just bought a smaller software firm, and a revenue workbook arrived with the deal. It is a multi-tab ASC 606 revenue recognition model, built by someone she has never met. She has been sketching arrows on a notepad to work out which schedule drives which number.

Claude in Excel is suited to this job, because it can explain a workbook that the user did not build, whether it was acquired in a transaction or inherited during an audit. Priya opens the model, brings up the Claude sidebar, and asks how the tabs connect. Claude reads every sheet first and then maps the structure for her: how the schedules tie together, where data flows, and what feeds into what. That map replaces her notepad arrows and gives her a base for follow-up questions.